"Can the weekly job try the new capability too?" asks the product owner of a travel-itinerary app. The job is a Java service that sends thousands of trip plans to Claude in the background, and the capability is still in beta. The developer's first idea is to drop the SDK and hand-write the HTTP call.

No such detour is needed. The service uses the Message Batches API, which handles Messages API requests asynchronously at 50% of standard prices, and the Claude Java SDK offers two paths to it:

```java
client.messages().batches()         // standard batches
client.beta().messages().batches()  // batches that need a beta feature
```

The weekly job moves to the second path. With that move, `BatchCreateParams` is imported from `com.anthropic.models.beta.messages.batches`, result classes take a `Beta` prefix (`BetaMessageBatch`), and the beta's name is passed to `.addBeta(...)` on the outer `BatchCreateParams` builder.